A bike-shop assistant on the Claude API needs two kinds of change partway through a chat. When the shop closes for the day, Claude needs new instructions. When a customer asks about a tricky drivetrain swap, the app wants Claude to work harder. The developer currently fakes both by slipping notes into the customer's own messages.

Claude Platform has a feature for each need, and both are built on system messages. For the new instructions, the app appends a mid-conversation system message, which works on the models that accept one: `https://platform.claude.com/docs/en/build-with-claude/mid-conversation-system-messages.md`.

For working harder, the fit is per-message effort. Effort is the Claude API parameter whose levels trade cost against quality. A per-message effort request combines a system message with a beta header, and its exact shape and supported models and platforms are at `https://platform.claude.com/docs/en/build-with-claude/effort-per-message.md`.